A head of developer training has watched her company spend weeks comparing AI coding products. Now that one has been picked, colleagues consider the job finished. She suspects more remains and wants to know what else belongs on the plan.

Anthropic's guide on scaling agentic coding argues that success "isn't just about choosing the right tool." It says success comes from thoughtfully orchestrating change in four areas: workflows, team dynamics, skill development, and how engineering success is measured. Anthropic bases the argument on its work with engineering teams across various industries and company sizes, where it says it identified the critical factors separating thriving agentic engineering cultures from those that struggle. Skill development is the part she owns. She can bring the other three areas to the engineering leads as work that still needs planning after the tool is chosen.